`platform_file_uploaded`, `platform_file_content_downloaded`, and `platform_file_deleted` are the activity types that the Compliance API's Activity Feed logs for the Claude Files API. They correspond to `POST /v1/files`, `GET /v1/files/{file_id}/content`, and `DELETE /v1/files/{file_id}`, made from the Claude Console, a CLI sign-in, or a Developer API key. Listing files and retrieving metadata produce no entry. Recording happens only while the organization's Compliance API is on, and operations from periods when it was off cannot be recovered later.